**A status line for an agent built on Claude Sonnet 5.6**

A coding assistant might need only a compact status line that tells the user which part of the job is underway. Claude Sonnet 5.6 can supply that text as a stream of short titles describing its current work. The tradeoff is that the thinking summary is replaced by them. The feature is called thinking titles, it is in beta on Claude 4 and later models, and a request selects it with `display: "titles"`.